**Troubleshooting: data persists although the organization has Legacy ZDR**

*Symptom.* Your organization has a legacy zero data retention (Legacy ZDR) arrangement for the Claude API, under which prompts and responses are not stored at rest after the response returns, and you find or suspect that some data is still kept.

*Check whether the data came from Claude Managed Agents.* That product is a stateful resource, and its session transcripts stay until you delete them. Legacy ZDR does not cover it. Self-hosted Claude Managed Agents is the exception, where storing the transcripts falls to you.

*Check whether someone worked in the Claude Console.* All Console usage is excluded from Legacy ZDR, and the playground counts as Console usage.

*Check the features in the request.* Legacy ZDR applies to the Messages and Token Counting APIs only for features that the feature eligibility table lists as eligible. A feature marked "No", with code execution as an example, is uncovered even though it is called through `/v1/messages`.

*Check Claude Code's settings.* Claude Code used with API keys from a Commercial organization (one under the Commercial Terms of Service) is covered. With metrics logging enabled, however, usage statistics and similar productivity data are exempt and may be retained.

*Check what left Anthropic's systems.* Data handled by third-party websites, tools or other integrations is outside the arrangement. Some of those services may offer something similar, so read each one's data handling practices.

*Check for flagged content or a legal hold.* Legacy ZDR covers neither.